**Q: Mid-conversation system messages in the Claude API have strict placement rules. Do they cover the empty one that only sets effort?**

Not when it stands alone. An ordinary `role: "system"` message must follow a user message (or an assistant message ending in server-tool use), must be last or followed by an assistant turn, and can't be `messages[0]`.

An effort-only message, with `content: []` and `output_config: {effort: ...}` under the beta `mid-conversation-output-config-2026-07-01`, is exempt and accepted at any position on supporting models such as Claude Opus 5.6. Still, add it after everything you've already sent, and leave it there in later requests. The exemption ends when it's adjacent to a system message that has content: then both messages have to obey the placement rules.